**Q: A Claude Code agent proxy profile moved from "all" access to "list", yet `repos_added` and `repos_removed` are both empty in the compliance event. Why?**

Both lists are left empty whenever the change involves "all" access. In the `ccr_agent_proxy_profile_updated` activity returned by the Compliance API (`GET /v1/compliance/activities`), those two fields of a `github_access_changes` entry normally name the repositories the profile can now read and write to and the ones it can no longer write to. The legacy "all" mode, which can no longer be assigned, grants every repository regardless of any explicit list. Empty lists here therefore do not mean that access stayed the same. Compare `previous_access_mode` with `access_mode` to see the mode change, and read `repo_count` for the read-write total afterward.